**Where Claude's warehouse SQL guidance lives**

To help Claude produce correct, performant, readable queries in PostgreSQL, Databricks, BigQuery, Snowflake and other major data warehouse dialects, Anthropic's Data Analyst plugin includes a dedicated skill file. The plugin is published on GitHub in anthropics/knowledge-work-plugins, and the file sits at `data/skills/sql-queries/SKILL.md`. Its name is sql-queries, and its front matter carries this setting:

```yaml
user-invocable: false
```